Convex MCP, a Model Context Protocol server for the Convex backend platform, is started with one command, according to the claude-automation-recommender skill in the Claude Code Setup plugin:

```
npx convex mcp start
```

The skill states that it lets Claude introspect the live deployment, covering tables, function specs, env vars and logs, and execute queries and mutations against that deployment. Tools it names for this include `tables`, `function-spec`, `data`, `run-once-query`, `logs` and `env list/set/get`.